**From raw inputs to per-spot cell type proportions**

Getting cell type proportions for each spot of a spatial transcriptomics sample takes six steps in Anthropic's bio-research plugin. Two loading steps come first, one for the spatial data and one for the single-cell reference. A preparation step then restricts both to the genes they share. Two training steps follow: a conditional scVI model, CondSCVI, on the reference, then the deconvolution model on the spatial data. The last step retrieves the proportions. The plugin's scvi-tools skill presents this sequence as its DestVI deconvolution workflow.